A role on a resource can go to a member, a group, the whole organization, an account outside the organization, or an invitee known by email address. The Claude Compliance API feed at `GET /v1/compliance/activities` labels these cases "organization_member", "group", "organization", "account" and "email", which are examples rather than a closed list. The label sits in the `target_type` field of both `role_assignment_granted` and `role_assignment_revoked` activities, and the field may be absent or null.